"We've been collaborating with members of the ecosystem on the standard, and we're excited by early adoption." Anthropic wrote this sentence in the "Distribution and sharing" chapter of "The Complete Guide to Building Skills for Claude." The standard in question is Agent Skills, which Anthropic released as an open standard on the belief that one skill should work on Claude or on other AI platforms.